An operations analyst's dashboard shows every agent run as either "done" or "failed". She guesses the reasons by reading the final text, which is slow and unreliable.

With the Claude Agent SDK, the primary way to check how the loop terminated is the `subtype` field of `ResultMessage`, available in Python and TypeScript:

- `success`: the loop ended. Check `is_error` and `stop_reason` to see whether Claude finished the task.
- `error_max_turns`: the `maxTurns` limit was hit first.
- `error_max_budget_usd`: the `maxBudgetUsd` limit was hit first.
- `error_during_execution`: an error, such as a cancelled request, interrupted the loop.
- `error_max_structured_output_retries`: no valid structured output was produced within the configured retry limit. Either every attempt failed validation, or a model fallback retracted the completed output with no successful retry.

Recording the subtype gives her dashboard five distinct outcomes.